Before a developer spends weeks assembling corrected contract summaries as training data for Claude, one availability limit deserves a check. Retraining the model on a custom dataset, known as fine-tuning, currently runs through a single platform, and that platform is Amazon Bedrock. For further reading, the AWS launch blog covers the fine-tuning of Anthropic's Claude 3 Haiku model on Bedrock.